Help desk tickets keep arriving from new hires who picked the wrong account type or the wrong organization when signing in to Claude Code. Omar, the IT administrator at a company on Claude Enterprise, wants those choices made for them.

Two Claude Code managed settings handle this. `forceLoginOrgUUID` accepts one org UUID or an array and blocks login to any other org. A single UUID also auto-selects that org at login. `forceLoginMethod` takes `claudeai`, `console` or `gateway`. It is recommended alongside so users skip the account-type chooser, but the org restriction applies without it.

```json
{
  "forceLoginOrgUUID": "298e7cb2…",
  "forceLoginMethod": "claudeai"
}
```

The UUID above is a shortened example, so Omar substitutes his organization's full value. Delivered as an endpoint-managed file or MDM policy, the org restriction also covers the first login, which server-managed settings can't catch.